On Monday morning, the manager of a wedding photography business wants a quick status check on the free offer his studio runs to attract couples. How is it performing, who looks most promising, what does the form ask, how much credit is left, and is the web address in order?

Productised, a plugin in the Claude marketplace for AI-powered lead magnets (free offers that draw in prospective customers), lists retrieval tools whose names match each question:

- Performance: `get_analytics`
- Most promising contacts: `get_hot_leads`
- What the form asks: `get_form_questions`
- Credit: `get_credits`
- Web address: `get_domain_status`

Each name begins with `get_`. The first two correspond to claims in the Productised listing, which says users can surface their hottest leads and track analytics from a Claude conversation. The listing also says domains are included, which is the subject that `get_domain_status` names.